Who set up the job that drafts supplier emails every morning? The IT developer at a brewery on Claude Enterprise searches the organization's event history for the moment it was created and finds nothing.

The search fails because the Claude Compliance API does not cover the tasks themselves. No endpoint lists Cowork scheduled tasks or Claude Code cloud scheduled tasks (formerly called routines), and the Activity Feed records nothing when a user creates, edits, or deletes one.

For Cowork, the runs offer a way in. They appear as remote sessions with the same owner as the task, and `scheduled_task_id` identifies the task whose run started the session. Claude Code runs are cloud sessions, which the session endpoints usually don't return.

Deleting a task also deletes the sessions its runs started, and deleted remote sessions cannot be recovered. The developer should export any wanted transcripts before anyone removes the job.